An office manager at a landscaping firm keeps a project folder with a mix of material: contracts saved as PDFs, letters in Word format, budget spreadsheets, site photos, plain notes, and a few scripts left by a contractor. Before adding a plugin to Claude, he wants to know whether a single one handles that many kinds of file.

The Desktop Commander plugin is a candidate. According to its Claude marketplace listing on claude.com, its file operations cover "text, code, PDF, DOCX, Excel, images, and structured data." Checked against his folder, the contracts fall under PDF, the letters under DOCX, the budgets under Excel, the photos under images, the notes under text, and the scripts under code. Structured data is the seventh category.

The same listing describes Desktop Commander as an MCP (Model Context Protocol) server that also covers terminal commands and process management.